**Credentials that Claude for M365 sign-out leaves unrevoked**

Sign-out in the Claude for M365 add-in requests revocation of only one credential, the Claude account sign-in, from the service that issued it. Every other credential remains unrevoked at its issuer. That list includes connector tokens, the tokens that Microsoft's sign-in library keeps, sign-ins to Vertex AI, Amazon Bedrock and Foundry, and a gateway token or API key.